# Worked example: turning span delivery on and off from Google Cloud (Anthropic managed)

A team uses Claude on Google Cloud (Anthropic managed) and has two telemetry destinations, which are targets that receive spans from workspaces. The first destination has an `exclude` list and the second has an `include` list. The team's staging workspace appears on both. They want staging spans to move from the second destination to the first.

One operation covers both changes. Remove a Telemetry Destination Workspace, `DELETE /v1/organizations/telemetry_destinations/{destination_id}/workspaces/{workspace_id}`, drops one workspace from one destination's list. On Google Cloud, that path is appended to a project-specific prefix on `claude.googleapis.com`, and the bearer token is printed by `gcloud`:

```bash
curl https://claude.googleapis.com/v1/projects/$ANTHROPIC_GOOGLE_CLOUD_PROJECT/locations/global/claudeOrganization/invoke/v1/organizations/telemetry_destinations/$DESTINATION_ID/workspaces/$WORKSPACE_ID \
    -X DELETE \
    -H 'anthropic-version: 2026-10-21' \
    -H "Authorization: Bearer $(gcloud auth application-default print-access-token)"
```

**First call.** The team sets `WORKSPACE_ID` to the staging workspace's `wrkspc_...` ID and `DESTINATION_ID` to the `tdst_...` ID of the `exclude` destination. Staging leaves the exclusion list, and its spans start going to that destination.

**Second call.** They keep `WORKSPACE_ID` and change `DESTINATION_ID` to the `include` destination. Staging leaves the inclusion list, and its spans stop going there.

Each success returns 200 with a `DeletedTelemetryDestinationWorkspace` object whose `type` is `"telemetry_destination_workspace_deleted"`. The two responses carry the same `workspace_id` and different `telemetry_destination_id` values.

Had the team picked a destination whose list did not contain staging, the API would have returned 404.